**The missing column that marks a cost file**

An export listing a work order and hours can look like operation-level data, but without an operation sequence it is a work order cost file. Claude for Manufacturing's data-consolidate skill says to call it that and keep it out of the `operation_actuals` tab. To qualify for that tab, a file needs five things: production work order, operation sequence, work center, booked hours (either setup and run, or a single lumped figure) and completed quantity. It will often include part number, closed date and unit of measure too. A file meeting those requirements is operation actuals.